Before a newsletter goes out to subscribers, editor-in-chief Noor has to read it and say yes. The developer automating the pipeline behind a Model Context Protocol (MCP) server has split it into two separate tools, one to prepare and one to send, and tracks the state between them by hand.

MCP Tasks lets the pipeline run as one operation that pauses for a person. This extension for asynchronous MCP operations suits human-in-the-loop workflows: approval gates, review steps, and anything else that waits for user confirmation. When the draft is ready, the server moves the task to the `input_required` status. The client, polling with `tasks/get`, finds the approval question in the `inputRequests` map and presents it to Noor. Her decision goes back to the server through `tasks/update`, and the client resumes polling until the task reaches a terminal status.